A subtitle translation tool runs Claude Opus 4.7 on Microsoft Foundry (hosted on Anthropic), letting the model puzzle over wordplay and breeze through plain dialogue. Its developer is weighing a move to Microsoft Foundry (hosted on Azure) and assumes that nothing changes.

The tool relies on adaptive thinking, where Claude determines per request whether and how long to think, and the two hosting options list different models for it in the Messages API. Only the Anthropic-hosted option lists Claude Opus 5.6, 4.7, and 4.6; Claude Sonnet 4.6; Claude Fable 5.2, 5.1, and 5; and Claude Mythos 5.2, 5.1, and 5.

To keep Claude Opus 4.7, the developer stays with Anthropic hosting. Moving to Azure hosting means choosing Claude Opus 5.5, 5, or 4.8, Claude Sonnet 5.6, 5.5, or 5, or Claude Haiku 5.5, all of which both options list.